**Q: Are /announce and /brief in the Rootly plugin for Claude the same thing underneath? It looks that way to me.**

Yes, both are aliases for one skill, `incident-communications`, which drafts responder, executive, customer or incident commander handoff updates from Rootly incident evidence. An alias here is a slash command that stands for one of the plugin's skills. The Rootly plugin has three other aliases. `/action` stands for `retrospective`, the skill that prepares post-incident reviews. `/alert` stands for `alert-triage`, which assesses alerts and alert groups. `/cover` stands for `on-call`, which looks up coverage and shifts and recommends coverage changes.